The line that prints the generated output also changes when Text Completions code is ported to Messages for the `anthropic` Python SDK 1.x. A completion exposed its output in one field, whereas a message returns blocks, so the ported code selects the blocks of type `"text"` and concatenates them.

```python
# Before: result of client.completions.create()
print(completion.completion)

# After: result of client.messages.create()
print("".join(b.text for b in message.content if b.type == "text"))
```

The source of the text in the new version is the `message.content` field.